**A status light for a night-shift operator**

Overnight at a print shop, Sam supervises an agent that prepares job tickets. He asks for a simple colored light that tells him whether it needs him. The developer's prototype guesses from how long the stream has been silent.

Guessing is unnecessary with Managed Agents on Amazon Bedrock, because the Stream Events endpoint of the beta Claude API, `GET /anthropic/v1/sessions/{session_id}/events/stream`, reports session status through four events:

| Event | Meaning |
|---|---|
| `session.status_running` | The session is active and the agent is working. |
| `session.status_idle` | The agent has paused and awaits user input. |
| `session.status_rescheduled` | The session is recovering from an error state and is rescheduled for execution. |
| `session.status_terminated` | The session has ended through an error or completion. |

The light should summon Sam on `session.status_idle`. A terminated status should not be labeled as success on its own, since it also covers errors.